**Features compatible with structured outputs**

Structured outputs, which make Claude's responses follow a schema, work with three other Claude API features. Batch processing handles structured outputs at scale with a 50 percent discount. Token counting returns a count without compiling the schema. Streaming delivers the structured output in pieces. A developer who adopts structured outputs can keep using any of the three.